**Q: Our test suite has grown for years, and honestly I suspect a lot of it is clutter, but I can't tell which tests are worth having. Does the Scapegoat plugin for Claude do anything for tests we've already written?**

Yes, that is the job of its `test-audit` component. The plugin's marketplace listing says `test-audit` audits tests that already exist, and it can work at three scopes: a diff, a file or a whole suite. Each test receives one of four verdicts, which are keep, merge, rewrite or delete, and the verdict comes with the reason for it. The stated goal is that a suite loses its noise. For an old suite like yours, you could audit the whole thing or look at a single file.